**Five wrong assumptions about web domain limits in Claude Managed Agents**

**"Turning off web search for the organization kills running work."** It does not end the session. After an administrator disables web search on the Claude Console's Capabilities page (platform.claude.com/settings/capabilities), `web_search` calls hand the agent an error result and the session continues. Turning off web fetch does the same for `web_fetch` calls.

**"Only the first URL of a fetch is checked."** Where the organization has set allowed or blocked domains for web fetch, a redirect's destination has to pass the organization's list and the agent's per-tool lists, exactly as the requested URL does.

**"`example.com` in `allowed_hosts` covers every subdomain."** `allowed_hosts` is the host list of a cloud environment with `limited` networking, and an entry there matches one exact host unless it starts with `*.`. Subdomain coverage belongs to entries in a web tool's domain list. The tool entry `docs.example.com` is within `["docs.example.com"]` or `["*.example.com"]`, but not within `["example.com"]`.

**"The config sits where it does in the Messages API."** The names `allowed_domains` and `blocked_domains` are shared, but the Messages API reads them from the `web_search` or `web_fetch` tool in the request. Managed Agents reads them from the agent toolset and accepts no more than 64 domains per list.

**"Every web setting has a control on the Built-in tools card."** On the Console's agent form, the `web_search` and `web_fetch` rows of that card handle allowed and blocked domains. `user_location` and `max_content_tokens` are set in the Raw view of the agent's configuration.